Each time a catering company books a new event, a coordinator opens a claude.ai project for it, and someone has to label that project so its spend lands under the right event. The developer of the booking system wants the labeling to happen automatically.

The Admin API for project tags, released in beta on December 10, 2026, supports this for Claude Enterprise organizations. Project tags classify the organization's usage and cost. From its own systems, an organization can do three things with the API: list its tag keys, add values to a tag key's list, and set the tags on claude.ai projects.

The booking system can follow that order. It lists the tag keys to find the one used for events, adds the new event as a value, and sets the tag on the event's project.